Henrik, a game studio's build engineer, has approved a list of pieces for his Claude Code plugin and is impatient for code. He wonders why Claude returns with more questions instead of files.

He has reached Phase 3, Detailed Design & Clarifying Questions, of the plugin-dev command `/plugin-dev:create-plugin`. The command marks it "CRITICAL", calls it one of the most important phases, and says "DO NOT SKIP." Its goal is to specify each component in detail and resolve all ambiguities.

For every component in the plan, Claude identifies what is still underspecified. It presents all of its questions in organized sections, one per component type, so Henrik's skill questions and agent questions arrive grouped separately. Claude waits for his answers before proceeding to implementation. The phase ends with a detailed specification for each component.